Was the rule archived, was its ID never valid, or is this JWT simply not allowed to use it? The response from Anthropic's Workload Identity Federation exchange cannot answer that, since a single `401 authentication_error` covers all three situations in order to prevent enumeration of rules. The Claude Console is where to settle it: compare the `federation_rule_id` your workload sends with the rule's actual ID there, and verify that the rule is not archived.